**Reply to a Ski Resort Asking for a Custom-Trained Claude**

Dear Marta,

You asked whether we could train Claude on your lift schedules, trail reports and rental prices. What you describe is fine-tuning: taking a language model that has already been pretrained and training it further on extra data, so that it picks up and imitates that data's patterns. The method can adapt a model to a domain, a task or a writing style. It also carries a risk, since the chosen data can shift the model's performance and its biases, and both the data and those effects have to be weighed carefully.

The Claude API does not currently offer fine-tuning. If you still want to explore it, the route is to ask your Anthropic contact. Keep in mind that you would not be starting from a bare language model. Claude, Anthropic's AI assistant for life and work, rests on a large language model that has been fine-tuned to be a helpful assistant and trained with RLHF (reinforcement learning from human feedback).

For your case I suggest retrieval augmented generation, or RAG. It joins information retrieval to text generation, which makes answers more accurate, more relevant and better grounded in evidence. The model draws on material from outside its training data and leans less on what it memorized. RAG is especially useful where information must be current, where it belongs to a specific domain, or where sources need explicit citation. Trail reports that change every morning meet the first two conditions.

RAG has a limit of its own. Its results depend on how good and how relevant your knowledge base is, and on what gets retrieved when a guest asks. If last season's price list is still in the collection, or the search returns the wrong trail, the answer suffers.

Regards,
Tomás